Before agreeing to hire two more technicians, the founder of a solar installation company wants to know how much cash the business holds and where recent spending went. Waiting for someone to build a spreadsheet would delay the decision. If the company runs its books on Rillet, the agentic ERP (enterprise resource planning system) listed on Claude Marketplace, he can simply ask. Rillet users can pose questions about revenue, cash, spend or balances, and AI agents investigate. The agents work from live general ledger data, meaning the company's central record of accounts as it currently stands, and from the source transactions behind those accounts. Rillet's listing calls this capability "instant financial intelligence." The founder's two questions fall under cash and spend, both of which are among the topics the listing names.